`claude_code_metrics.core_metrics`, an object in Claude Enterprise Analytics API user activity, loses accuracy for organizations with customer-managed encryption keys. Its `commit_count` and `lines_of_code` (lines added and removed) can be zero, and `pull_request_count` can fall short of the real number. Skill counts are affected too. A skill that a user starts in Claude Code or Cowork by typing a slash command such as `/skill-name` is missing from skill usage and from Cowork skill counts in user activity. Skills that Claude invokes without a slash command are still counted.